Staying on a Claude 4-series model narrows the options for running a dream, the research preview job in Claude Managed Agents that rebuilds an agent's memory store from session transcripts. Three models of that series appear among those supported on the Claude API. From the Sonnet family it is Claude Sonnet 4.6, and from the Opus family the two are Claude Opus 4.7 and Claude Opus 4.8.